**I've seen Claude used for an event sign-up PDF. I run a small consultancy and don't host events, so is the fillable form idea any use to me?**

Event registration is only one of the interactive PDF forms that Claude can design. Client intake forms, feedback surveys and application forms are also on the list, and Claude tailors each to your requirements.

For a consultancy, a client intake form or a feedback survey is a natural fit. Tell Claude which kind of form you need, what information it should gather, who will fill it out, and which fields or sections to include. Recipients can open the resulting PDF in any PDF reader, enter their answers and send it back.